**Submitting a form and saving a file**

An operations engineer, Greta, has an assistant that drafts incident summaries. After each draft she submits it to a web service by hand and then saves a copy to disk. She wonders which part of the Model Context Protocol (MCP) covers those two chores.

Both appear in the MCP specification version 2026-07-28 as its examples of Tools: API POST requests and file writing. Tools are the model-controlled server primitive, meaning a server-provided building block made of functions exposed to the LLM to take actions.

Greta's MCP server would therefore offer one Tool that sends the POST request and another that writes the file. One distinction helps her sort the rest of the design. File writing is an action and is an example of Tools, whereas file contents are contextual data and are an example of Resources, which the client attaches and manages.